A backend engineer at a tutoring company needs the server to email parents a note after each online lesson, sent from the company's Zoom mailbox. She knows how to make HTTP calls but not which address to call.

The Zoom Mail reference in the partner-built Zoom plugin for Claude (Anthropic's knowledge-work-plugins repository) points server-side email work to the Zoom Mail REST API. Its base URL is:

```
https://api.zoom.us/v2/emails
```

Sending a message is a POST to `/emails/mailboxes/{email}/messages/send`, where `{email}` is the address of the mailbox the message goes out from. In the reference's JavaScript example, the mailbox is a variable and the full request URL reads:

```javascript
`https://api.zoom.us/v2/emails/mailboxes/${mailbox}/messages/send`
```

She fills in the tutoring company's sending address as the mailbox and issues the request with the POST method from her server.